**`BetaManagedAgentsCustomToolInputSchema`**

`BetaManagedAgentsCustomToolInputSchema` is an object in the beta Claude Managed Agents API that serves as the JSON Schema for a custom tool's input parameters. Its `type` field has the value `"object"`. Two other fields are optional and accept null: `properties` is a map whose values are typed as unknown, and `required` is an array of strings.

```
BetaManagedAgentsCustomToolInputSchema object
  type: "object"
  properties: optional map[unknown] or null
  required: optional array of string or null
```